After Claude writes a first analysis, a developer can paste that text into a new prompt and ask Claude to check the statements or develop them further. Contradictions may be found and fixed in the process. Feeding outputs back through follow-up prompts in this manner is termed iterative refinement, an advanced technique for reducing hallucinations (text that is false or inconsistent with the given context). It is not a complete cure, particularly where a high-stakes decision is involved.